**A long refactor on a train connection**

Ben, a backend developer, asks Claude for long refactors on his team's server and leaves his laptop open on the train so the work isn't lost. His administrator has the opposite worry: processes left behind after people disconnect.

Both are covered by SSH remote sessions in Claude Desktop on third-party (3P), version 1.40609.0 or later. The Claude Code engine runs on the host and can keep running while Claude Desktop is disconnected. Three options deal with disconnects and time limits: keeping a long turn running, alerting the user, and limiting how long engines run with no connection. The first two serve Ben, and the third answers his administrator.

Permission prompts still appear in Claude Desktop, and the engine waits on the host until Ben answers them.